Findings from a 201-part corpus have to be gathered somewhere, and Anthropic did that in a final session that used no subagents. What preceded it took one of two forms on Claude Managed Agents. A single model could work part by part, one session each, with earlier findings passed forward. Alternatively, a lead model at `high` effort could call a single predefined subagent once for every part, as many as 25 concurrently, while inline agents and dynamic workflows stayed off. That second form, used in Anthropic's internal defect-search benchmark, is `multiagent_20261001` multiagent orchestration.